**Q: I added an allow rule for `rm`, which I believed covers external drives too. Claude Code still stops on `rm -rf /Volumes/USB/build`. How do I get it through?**

An allow rule for `rm` doesn't clear the mounted drive prompt, which appears on macOS, Linux, and WSL. Claude Code handles such a command as a critical-path removal, like an `rm` on a protected directory, so you get a prompt or a denial depending on your permission mode.

Approve the prompt to let the `rm` run, or turn the prompt off by starting Claude Code from a shell with this variable set:

```bash
export CLAUDE_CODE_DISABLE_MOUNTED_DRIVE_RM_PROMPT=1
claude
```

With it off, some removals can still prompt in Manual mode, such as a target outside your working directories.